**A colleague mentioned that a big legal information company was an early Claude 2 customer on Bedrock. I think she meant LexisNexis. Do I have that right?**

Yes. Anthropic's August 23, 2023 announcement of Claude 2 on Amazon Bedrock featured LexisNexis Legal & Professional and said that Claude 2 via Amazon Bedrock would help power LexisNexis' legal AI capabilities. Anthropic described the company as a leading global provider of information and analytics with customers in more than 150 countries, spread across law firm, corporate, government and academic markets. It also described LexisNexis as committed to responsibly developing AI solutions with human oversight.